**Making sure a policy hook actually starts**

A Claude Code hook with a wrong script path cannot enforce its policy, and on most events the action goes ahead. On the hook's first run, look for a `hook failed` notice. A shell line such as `/bin/sh: /path/to/hook.sh: No such file or directory` means the script was never executed and the configured path needs checking. To have the action blocked whenever the hook is unable to start, add this field to the command hook (Claude Code v2.1.295 or later):

```json
"onFailure": "block"
```